A Claude Code user on a subscription plan who wants faster responses pays for them from usage credits, because that is the only way fast mode is billed on those plans. The model choice matters too. On the Anthropic API, Fable 5.2 and Opus 5.5 can run at the higher speed, and Opus 5 can do so in research preview. Opus 5.6 is the exception, since fast mode has no general availability on that model.